**Q: We have one job polling marketplaces and another reading other plugin data. I figured each endpoint gets its own rate limit, so they won't interfere. Right?**

No, they draw on the same allowance. In the Claude API's beta Plugins API, available to Claude Enterprise organizations only, every `GET` request and every validation request shares a single limit of 300 requests per minute. Calls to List Plugin Marketplaces (`GET /v1/organizations/plugin_marketplaces`) are part of that total.

The count is kept for the organization the key was created in. If the key has no organization of its own, the requests count against the parent organization. Because the limit belongs to the organization, two jobs using keys created in the same organization split those 300 requests per minute between them, so plan their combined volume.